**Who does Claude think is talking when my harness adds a system-role entry late in `messages[]`: me, or the person chatting?**

You, the operator. On Claude API models that support mid-conversation system messages, an appended `{"role": "system", ...}` message is treated as an instruction with operator authority, and it is not read as user text. A travel-booking agent's harness can therefore announce "stop offering flights from this airport" midway through a session and have it land as an operator directive.

Appending also preserves the cached prefix, which editing the original system prompt would invalidate, and it needs no beta header. Model support is not universal. For a model without it, the fallback is a `<system-reminder>` text block in the user turn.